**A Python Bedrock call with no keys in the code**

When `AWS_ACCESS_KEY_ID` and `AWS_SECRET_ACCESS_KEY` are in the environment, or `~/.aws/credentials` is filled in, Python code can call Claude on Amazon Bedrock's `bedrock-runtime` endpoint without listing keys. Temporary credentials can be supplied through `aws_session_token`. For models numbered 4.6 or lower, such as Claude Opus 4.6, pin the SDK below version 2 (`anthropic[bedrock]<2`), because the latest SDK's default API version, `2026-10-21`, can produce a 400 error. The class to import is `AnthropicBedrock`.

```python
from anthropic import AnthropicBedrock

client = AnthropicBedrock(aws_region="us-west-2")

message = client.messages.create(
    model="global.anthropic.claude-opus-4-6-v1",
    max_tokens=256,
    messages=[{"role": "user", "content": "Explain tides in one sentence."}],
)
print(message.content)
```